**Q: Before my team can @-mention Claude in our Slack channels, we have to buy each of them a Claude seat, right?**

No. With Claude Tag, mentioning Claude in a Slack channel doesn't require the sender to have a Claude account or a seat. By default, anyone in the workspace can use it that way.

Your organization can narrow this with the member access setting. When that restriction is in place, members who fall outside it are declined when they mention Claude. So if a teammate receives a message about permissions or access, your organization is restricting who can use Claude. Take it to your Claude admin, the person who manages your organization's Claude account at claude.ai.